Dan keeps a spreadsheet of which Claude models Google Cloud's Agent Platform offers in which region, and checks it whenever he edits the configuration of his team's Claude apps gateway. He would like to retire the spreadsheet.

The global endpoint does that job. On a `vertex` upstream, the `gateway.yaml` entry that routes model requests to Google Cloud's Agent Platform, he sets the region to `global`:

```yaml
upstreams:
  - provider: vertex
    region: global
    project_id: example-prod
    auth: {}
```

With `region: global`, Google sends each request to a region that is available, so Dan no longer follows per-region model availability himself. A named region behaves differently: `region: us-east5`, for example, pins every request to `us-east5`. If his team later wants all traffic in one location, he can switch back to a specific region.